`ask_tellme` is the only tool shown under "Tools" on the Claude marketplace page for the Embat plugin. The plugin lets users ask Embat about cash, debt, payments, and accounting in plain language. The tool's name includes TellMe, which the same listing describes as read-only and as inheriting the user's existing permissions.